**Sending a recipe card back to the chat**

Cooks using Amara's meal planner in Claude open a recipe in the panel beside the conversation. When they finish, they want a "Done" button that tucks the recipe back into the chat.

The planner is an MCP App, and the recipe is shown in a view, one rendered instance of the app's UI. To return a view to the conversation, the view calls `requestDisplayMode` from the MCP Apps SDK with `inline`, the mode that Claude reports for a view in the conversation. The view must support `inline`.

```ts
const { mode } = await app.requestDisplayMode({ mode: "inline" });
```

One exception matters: while an approval or sign-in prompt is open, Claude refuses an `inline` request from the side panel. The call still resolves, with the view's existing mode, so Amara checks that `mode` equals `"inline"`.